On Claude Sonnet 5.6, Claude Opus 5.6 and Claude Fable 5.2, the model chooses its own amount of thinking, guided by effort, and this mode is always on. Its name is adaptive thinking, and Claude Haiku 5.5 has it too, without the "always on" label. Earlier Claude models such as Claude Opus 4.5 take a manual approach through `budget_tokens`, which is called extended thinking.